**Q: I'm cataloguing the integrations our team uses with Claude and want exact identifiers. I counted eight tools on the Turkish Airlines MCP App. Is that correct, and what are they called?**

Eight is correct. The Claude marketplace listing for the Turkish Airlines MCP App names these tools:

```
flight-status
flight-status-by-route
search_flights
search_inbound_flights
get_city_guide
get_airline_promotions
get_booking_details
get_booking_baggage_allowance
```

Copy the punctuation carefully, because it is mixed. The two status tools, `flight-status` and `flight-status-by-route`, are written with hyphens, while the other six use underscores. Two of those six begin with `search_` and four begin with `get_`, including the pair for bookings, `get_booking_details` and `get_booking_baggage_allowance`.